An API key created outside the organization being read, such as a parent-organization key, has its own entry in the Compliance API's Security posture schema: all attestation `comment` fields are `null`, repeating the request changes nothing, and the `comments_status` value is `requires_organization_key`. A failure to read comments for one particular response is a separate case. It may clear on a later request, or it may last until the customer does something, and the schema names it `unavailable`.